**Risk register for scheduled deployments on a self-hosted server**

Scheduled deployments in self-hosted Claude Managed Agents (requested through your Anthropic account team) handle repeating work, such as a nightly report, with no scheduler of your own. Each run is a new session.

| Risk | Cause | Response |
| --- | --- | --- |
| All schedules stop silently | Your own authorization service replaces the built-in roles. The feature becomes unavailable and existing deployments stop without an alert. | Have a scheduler such as cron start each session. |
| Storage fills | Sessions of finished runs aren't archived. On Kubernetes, each keeps a 10 GiB volume, so an hourly schedule adds 240 GiB a day. | Free the sessions' volumes, or change `sandbox.workspace.size`. |
| A former colleague's jobs continue | Sessions keep starting in the name of someone who left or lost their role. | As an administrator, list by their subject (the `sub` claim, or the one set with `subject_claim`), verify the creator, and archive each deployment. |
| Key-created jobs outlive the key | Runs continue after the server API key is replaced. | When a key holder leaves, list with `server` as the subject in `created_by_ids[]` and review. |
| Stopped jobs return | A backup restore undoes later pauses and archives. | Pause the restored schedules before starting a server. |
| A missed run goes unnoticed | No alert is set up. | Send metrics to Prometheus, then load `CMAScheduledRunsMissed` from `monitoring/prometheus-alerts.yaml` in the release's archive. Find `deployment_id` in the server's log when it fires. |

Both listing responses need the `managed-agents-2026-04-01` and `self-hosted-2026-12-01` betas, or the server lists everyone's deployments.